**Q: I called one of my tools a few times an hour ago to test it, and the Claude directory dashboard shows nothing for it. Shouldn't this be real time?**

It isn't real time. Server metrics in the Claude developer portal are in beta, are computed daily from directory usage, and can run up to 24 hours behind, so calls from an hour ago may not be reflected yet.

Low volume is the other likely cause, since small numbers are left out entirely:

- time windows with fewer than 5 calls are omitted
- per-tool rows with fewer than 5 calls are omitted
- per-product rows with fewer than 50 calls are omitted

A handful of test calls can therefore stay invisible even after the daily update.